Running a self-hosted environment for Claude Managed Agents (beta) involves a work queue that can be inspected and claimed items that can be stopped. Depth, pending work and workers come from `GET /v1/environments/{environment_id}/work/stats`, which is named WorkQueueStats. Ending an item after it has been claimed takes `POST /v1/environments/{environment_id}/work/{work_id}/stop`, which is named StopWork. Each of these requests is authenticated with `x-api-key`.